The skill-shipping checklist in CONTRIBUTING-skills.md, a template in Anthropic's single-agent-loop-kit repository, includes two items about where rules and text are allowed to live:

```markdown
- [ ] Hard limits are enforced in tools, not only written in the skill.
- [ ] It adds nothing to the system prompt.
```

Writing a hard limit into a skill's text is not sufficient, since a tool must also enforce it. A new skill must leave the agent's system prompt unchanged.